For a slightly higher cost per task, a team running Claude Sonnet 5.5 as a coding agent at `low` effort can make skipped and superficial checks rare, with no measurable shift in task quality. The sign that this is needed is a transcript in which changes are called complete but no test or build output appears. The remedy is a verification instruction in the system prompt: a paragraph telling the model that tests, a type-check, a build, or the changed command must actually be run against the change before it says the work is done.